The Claude Plugins API is available to Claude Enterprise organizations only, and that limit covers Create Plugin Version (`POST /v1/organizations/plugins/{plugin_id}/versions`), the endpoint that uploads a new version of an organization-owned Plugin. Two kinds of organization are explicitly excluded: Claude Platform organizations, also called Claude Console organizations, and organizations that have HIPAA readiness enabled.